The Course Quiz at the end of AI Fluency for pK–12 Educators, a Claude Academy course, contains 8 questions. Claude Academy lists its length as 6 minutes. Those 8 questions are spread across the ideas that the course taught, among them what AI Fluency means and how to keep student data protected while working with AI tools.